**Writing a good task for a Claude Code cloud session**

*I usually type something like "fix tests" at claude.ai/code and walk away. Is that enough?*

Give it more. A task description for a Claude Code cloud session, where Claude works on your repository on cloud infrastructure, should be specific in three ways.

Name the file or function. Either of these beats "fix tests":

```text
Fix the failing auth test in tests/test_auth.py
```

```text
Add a README with setup instructions
```

Paste the error output if you have it. Also describe the behavior you expect, not just the symptom you see. For the auth test, that means including the failure message and saying what the code should do. Type the description in the input box and press Enter to submit it.